**The `tool-results` directory and MCP images**

The session's `tool-results` directory under `~/.claude/projects/` is where Claude Code stores the original bytes of an image returned by a Model Context Protocol (MCP) tool. Claude is given the file's path and can crop, convert, or reuse the full-resolution image with tools such as Bash. Saving image results this way requires Claude Code v2.1.283 or later. Turning off session persistence with `--no-session-persistence` or `CLAUDE_CODE_SKIP_PROMPT_HISTORY` stops the file from being written, which leaves Claude with only the inline copy shown in the conversation.